Owen's last prototype for a booking flow disappointed his test participants. It had widgets that don't exist in the product, buttons that led nowhere and filler Latin text on every screen. He wants a better request for Claude Cowork.

Three prompt habits address those three faults. Limiting Cowork to the team's own materials means no UI is invented and everything maps to the real library. Describing what each interaction should do makes clicks actually move, so users test a flow and not pictures. Asking for realistic sample content replaces lorem ipsum with screens that read like the product. A fourth habit concerns inputs: Owen gives Cowork the source files directly, by placing his tokens and CSS in the working folder that Cowork reads, and they ship into the prototype unchanged.